The project-artifact plugin records the URL of a project status page after the first publish, because artifact URLs are minted by the server. With the URL saved, later refreshes land on the same address. The plugin's README, in Anthropic's `claude-plugins-official` repository, suggests bookmarking that URL or adding it to the team's hub so that others can find the page.